# Worked scenario: a tutoring app that resumes Claude Haiku 5.5 sessions

A tutoring app saves each student's conversation and reloads it the next day, sending the stored `thinking` blocks (the model's reasoning from past turns) back to the Claude API. Four planned features meet four rules of Claude Haiku 5.5.

**Letting students correct an old message.** Altering an earlier turn invalidates thinking blocks on Claude Haiku 5.5, a breaking change from Claude Haiku 4.5. Because this app sends the blocks back, its history has to be append-only. The correction is added as a new user turn instead of overwriting the original.

**Replaying sessions from a second account.** The developers want to rerun saved sessions under a separate account for evaluation. Thinking blocks from Claude Haiku 5.5 function only in the account that produced them or in one linked to it. Unless the second account is linked, each session should be replayed through its originating account, so the app records which account that was.

**Showing how the tutor reasoned.** A panel meant to display reasoning stays blank at first, because Claude Haiku 5.5 omits thinking text by default. With `thinking.display` set to `"summarized"`, the app receives summarized thinking to show.

**Forecasting input for long sessions.** By turn twenty, the context includes thinking blocks from all earlier assistant turns, each counted as input tokens. Claude Haiku 4.5 kept only the latest turn's blocks, so the rise in input tokens exceeds what the newer tokenizer alone would cause. To drop older blocks, the app uses thinking block clearing.